An admin who expects a developer's sign-in name in the OpenTelemetry collector right after the first `/login` has to wait for the next start of Claude Code, because the value is set only when Claude Code starts. The name comes from in-app Workforce Identity or Entra ID sign-in on version 2.1.345 or later, when its token names the developer and **End-user attribution** isn't off. If the token has no name, or the developer still uses their own credentials, the Claude account's email address is used. The field that carries this is `enduser.id`.